JPMorganChase's security team used Anthropic's frontier models to find and fix vulnerabilities faster, according to an Anthropic article dated November 9, 2026. Anthropic noted that it had first described this work in Project Glasswing. The article presented the security work as one of several uses of Claude at the firm, alongside software engineering and tools for financial advisors.